# Three files that wire up a house-style rule, compared

Built-in detekt rules can't express the "Kotlin source, Java callers" interop conventions of the Anthropic SDK for Java. The anthropics/anthropic-sdk-java repository therefore keeps custom rules for its house style in the `anthropic-java-detekt-rules` module. Apart from the rule class and its test, a new rule is named in three files, and each has a different job.

| File | What a new rule gets there | Convention |
|---|---|---|
| `AnthropicRuleSetProvider.kt` | Its registration | Alphabetical order |
| `src/main/resources/config/config.yml` | A default entry, `active: true` | Alphabetical order |
| `config/detekt/detekt.yml` | The setting that enables it | Under the `anthropic:` key, with any `excludes` |

The first is a Kotlin file, and the other two are YAML files that are easy to confuse. In `src/main/resources/config/config.yml` the contributor states the rule's default, which is `active: true`, and places the entry alphabetically among the others, just as the registration in `AnthropicRuleSetProvider.kt` is placed alphabetically. Enabling the rule for the Java SDK happens in `config/detekt/detekt.yml`, beneath `anthropic:`, and that is also the file where `excludes` for the rule are written.

To run detekt in the repository, use the lint script, which runs the ktfmt tool as well:

```bash
./scripts/lint
```